A Claude Code session whose requests don't go straight to the Anthropic API, for example one using Amazon Bedrock, can't use Remote Control. From v2.1.219 on, the error has a second sentence that states the cause of the rerouting. Earlier versions printed only the opening sentence, which reads "Remote Control is only available when using Claude via api.anthropic.com."